A partial block in Claude Tag is a block domain entry narrowed so that it refuses requests to only part of a host. By default, a block entry in a Claude Tag Bundle matches every port, method, and path of the hosts it names. The narrowed form is less dependable and can break some tools. Block entries are created with the Claude Tag API, which is in beta and open to Claude Enterprise organizations only.